**Code review: normalizing claude.ai project IDs before tagging**

A pull request adds Python helpers that collect claude.ai project IDs for the project tag endpoints, a Claude Platform beta that uses the beta header `ce-project-tags-2026-10-09`. The submitted version reads the same field from every record:

```python
def id_from_analytics(record):
    return record["id"]

def id_from_compliance(record):
    return record["id"]
```

**Comment 1: wrong field.** The Claude Enterprise Analytics API returns the ID in `project_id`. Only List projects in the Compliance API uses `id`.

```python
def id_from_analytics(record):
    return record["project_id"]

def id_from_compliance(record):
    return record["id"]
```

**Comment 2: cover both kinds of project.** Feed the analytics helper from two calls. Get Chat Project Usage covers classic projects, and `GET /v1/organizations/analytics/projects` covers the new projects experience. Both need the Analytics API turned on and the `read:analytics` scope. They report only projects with activity in the requested period, and for classic projects that means chat activity.

**Comment 3: split the credentials.** List projects needs the Compliance API turned on and the `read:compliance_user_data` scope. That scope lets a key read every chat, file, and project in the organization, so it belongs on its own key rather than on the key that sets tags.

**Comment 4: expect `chan_` values.** When a tagged project is in the new projects experience, the response's `claude_project_id` holds its `chan_` ID. Any code that matches responses to collected IDs should accept that form.

**Comment 5: one key per organization.** The pull request configures a single Admin API key. If the job runs across Claude organizations linked under a parent organization, each of them needs its own Admin API key, so the configuration should map organizations to keys.